Marcus is about to restructure the payment module of an online shop with Claude Code. He would like to see the approach written out before the large change begins, and he suspects that this job deserves different settings from the small fixes he made that morning.

Three Claude Code commands cover this during a task. Running `/plan` before a large change has Claude write a plan. Running `/model` changes which model the session is using. Running `/effort` adjusts how much reasoning the model applies.

The last two control separate things, so Marcus picks by need: `/model` when he wants another model, and `/effort` when he wants more or less reasoning from it. Each command goes at the start of his message, the only place where Claude Code recognizes one.